Kwame coordinates events for a university alumni office. He gave Claude the office's logo and a brochure so it could learn their look, and the result surprised him twice. The page that came back was short, and Claude replied with questions.

Both are expected when a Claude design system, the reusable record of a brand, is filled in through Upload brand files. The first draft is deliberately small. Claude then asks whether that is enough or whether to take it further, so Kwame can accept the draft or have it expanded. Claude is also designed to ask before it fills in a value that the files don't show. If the brochure never shows a value Claude would need, Kwame can expect a question about it. Design systems are in beta on Pro, Max, Ultra, Team and Enterprise plans and are unavailable on the Free plan.